**Q: I keep a shared system prompt in a file, but I'd like to add a line or two of inline text per run. I thought Claude Code made you choose either the text flag or the file flag?**

You can now pass both. Claude Code 2.1.283 (September 25, 2026) changed `--system-prompt` and `--append-system-prompt` to accept their text form and their `-file` form together. The text form takes the prompt directly on the command line, and the `-file` form reads it from a file.

When you supply the two together, the order is fixed: the file's text comes first, and the inline text follows it. That suits your setup, with the shared prompt in the file and the per-run lines placed after it.